**Q: Gaps of three quarters of an hour between turns: keep refreshing the 5-minute prompt cache, or pay for the 1-hour one?**

Pay for the hour, going by Anthropic's tests on Claude Fable 5.1 and Claude Fable 5.2 with 45-minute pauses on a 5-issue triage session.

On Claude Fable 5.1, the 1-hour cache averaged $0.59 USD per session. Keep-alive requests, which resend the unchanged prefix with `max_tokens: 0` every 4 minutes, averaged $0.71 USD. On Claude Fable 5.2 the figures were $0.53 USD and $0.65 USD. An unrefreshed 5-minute cache was well behind, at $1.68 USD on Claude Fable 5.1 and $1.43 USD on Claude Fable 5.2.

The keep-alive averages exclude sessions in which keep-alive requests were lost.